# Questions and answers: Claude Design, Claude Science and Cowork activity per member

These answers refer to rows returned by List User Activity, `GET /v1/organizations/analytics/users`. The endpoint is open to organizations on a Claude Enterprise plan and needs an API key with the `read:analytics` scope.

**Where is a member's Claude Design work reported?**
In `design_metrics`, which has four fields. `distinct_projects_created_count` covers projects created, `distinct_projects_used_count` covers projects the member worked in, `distinct_session_count` covers sessions, and `message_count` covers messages sent in Claude Design sessions.

**Which field shows remote compute jobs?**
`science_metrics.remote_compute_job_count` counts the remote compute jobs launched from Claude Science sessions.

**What is a delegation?**
It is a handoff to a specialized agent in a Claude Science session, counted by `science_metrics.delegation_count`.

**How are skills compared between Cowork and Claude Science?**
Both `cowork_metrics` and `science_metrics` have `skills_used_count`, the total skill invocations in that product's sessions. `cowork_metrics` also has `distinct_skills_used_count`, the number of different skills used.

**Do all three products report messages and sessions?**
Yes. `cowork_metrics`, `design_metrics` and `science_metrics` each have their own `message_count` and `distinct_session_count`.

**Which of these values can be slightly off?**
In date-range mode, meaning a request for several days instead of a single `date`, these are approximate with a typical error under 2%: all three `distinct_session_count` fields, `design_metrics.distinct_projects_used_count` and `cowork_metrics.distinct_skills_used_count`.

**Why is one of those fields null on a grouped row?**
The same five fields return null on aggregated rows, such as those produced by `group_by[]=rbac_group_id`, where a distinct count cannot be computed.